A developer at a museum keeps exhibit notes in a Python dictionary called `docs`, keyed by file name. She wants an MCP (Model Context Protocol) client to be able to ask her server, at one unchanging address, which notes exist.

A direct resource fits: it is an MCP resource, meaning data exposed to clients, whose URI is static. With the MCP Python SDK she writes:

```python
@mcp.resource(
    "docs://documents",
    mime_type="application/json"
)
def list_docs() -> list[str]:
    return list(docs.keys())
```

The URI `docs://documents` has no parameters, so `list_docs` takes no arguments. The function returns the dictionary's keys as a list of strings, and `mime_type="application/json"` hints to clients that the result is structured JSON. The SDK serializes the list for her.